**Text in my editor's built-in terminal looks scrambled when I run Claude Code, and I'm on WSL, where pasting screenshots used to fail. Was any of that addressed?**

Claude Code 2.1.157 dealt with both. In that release `/terminal-setup` began disabling GPU acceleration in the integrated terminals of VS Code, Cursor and Windsurf to prevent garbled-text rendering, so running that command is the step to try. For WSL, the same version fixed image paste through the `alt+v` keybinding and fixed screenshot paste on Windows 11. It also added support for dragging images in from Windows Explorer.